**Q: I thought that once an Agent Skill kicks in, the agent runs all its scripts and reads all its reference files. Is that right?**

That overstates it. After the agent has read the `SKILL.md` instructions, it enters execution, the third and final loading stage of Agent Skills. Here the agent follows the instructions, and it optionally executes bundled code or loads referenced files as needed. Running code and opening files are therefore conditional parts of the stage. Code you placed in `scripts/` or documentation you placed in `references/` is used when the work requires it. A skill with no bundled resources still goes through execution, with the agent simply following the written instructions.